**Q: I'd like Claude to tidy my inbox, set up filters, turn on my out-of-office reply, and accept invites. Does one permission cover all that?**

You need three write scopes in the local Microsoft 365 connector for Claude Desktop. `Mail.ReadWrite` handles the inbox: creating, updating, and deleting drafts; trashing, untrashing, and deleting messages; and applying or removing categories on messages. In Claude Desktop 19.39161.0 or later it also lets Claude mark messages read or unread. Filters and the out-of-office reply belong to `MailboxSettings.ReadWrite`, which creates and deletes mail filters, manages categories, and configures automatic replies. Invites fall under `Calendars.ReadWrite`, which creates, updates, deletes, and responds to calendar events. An administrator lists each in `scope` and consents it on the app registration.